A data steward worries that tidying up part and order numbers will erase what the original system actually wrote. If `wo 88202` becomes `WO-88202`, can anyone still see the first form?

In the claude-for-manufacturing plugin's consolidated dataset, yes: every join key is a pair of a key column and a `_verbatim` column. The contract lists six pairs and the tabs that require them:

- `part_number` / `part_number_verbatim`: any tab keyed by part, including `inventory`
- `production_wo` / `production_wo_verbatim`: production tabs
- `sales_order` / `sales_order_verbatim`: sales tabs
- `lot_number` / `lot_number_verbatim`: lot and inspection tabs
- `asset_id` / `asset_id_verbatim`: asset, downtime and maintenance tabs
- `supplier_id` / `supplier_id_verbatim`: `purchase_orders`

The contract's worked example has a normalized `production_output` row holding `WO-88202` beside `wo 88202`, and `PN-4471-B` beside `4471B`.